**How a Linux Zoom bot authenticates the Meeting SDK**

To authenticate the Meeting SDK, a Linux Zoom bot turns its SDK key and SDK secret into a JWT. The Zoom plugin's Meeting SDK Bot (Linux) example does this at step 3 of its `main()`, once the SDK is initialized. The token is stored in `AuthContext.jwt_token`, an auth service comes from `CreateAuthService()`, and the bot waits for the auth callback after passing the context to `SDKAuth`.

```cpp
// 3. Authenticate SDK with JWT
AuthContext authCtx;
authCtx.jwt_token = generateJWT(SDK_KEY, SDK_SECRET);
IAuthService* authService = CreateAuthService();
authService->SDKAuth(authCtx);
```